To retrieve a report about Zoom meetings, webinars, hosts, billing or activity, a developer sends a GET request to a path under `https://api.zoom.us/v2/report/`. There are 23 such operations, none using any other HTTP method, and the Zoom Meetings API groups them under the tag named Reports. That inventory appears in `meetings.md`, a REST API reference file of the partner-built Zoom plugin in anthropics/knowledge-work-plugins, at `partner-built/zoom-plugin/skills/rest-api/references/meetings.md`. The file advises checking Zoom's API Hub operation page for exact scopes before implementation.